Tomás filled a Claude Tag bundle with the mobile team's GitHub repositories, but he hasn't yet said who gets them. A bundle is a shared set of access, and its places determine which Slack channels can use what it holds. He wants the mobile channel covered, and perhaps more later.

The setting is **Where it applies**, on the bundle's page under **Claude's access > Bundles** in **Organization settings > Claude Tag**. It offers three levels of reach:

- **Every workspace and channel:** turn on the switch in the **Slack** row.
- **One workspace:** turn on the switch in that workspace's row.
- **One channel:** click **Add place**, choose the channel under **Where**, and click **Add**.

Tomás uses the third option for the mobile channel. Whichever level he picks, the last step is to click **Save changes**.